The Claude Opus 5.6 and Sonnet 5.6 System Card is Anthropic's detailed documentation for two models at once: Claude Opus 5.6 and Claude Sonnet 5.6. Both models share this one document, which is published at https://www.anthropic.com/document/claude-opus-5-6-sonnet-5-6-system-card. The Model cards page of the Claude Platform documentation links to it as a single entry.